On a Claude Team or Enterprise plan, two steps stand between a member and a connector (a link to an outside service) that the organization hasn't enabled yet. First, an Owner or Primary Owner turns it on for the organization by choosing it under "Browse connectors" and confirming with "Add to your team." Second, the member authenticates with the service personally, because enabling alone gives nobody access. Organization-wide authorization exists under a different feature, auto-connect.